# Controlling thinking on Claude Opus 5.6

Every Messages API request to Claude Opus 5.6 has thinking on. That differs from Claude Opus 4.8, 4.7, 4.6, 4.5 and 4.1, where a developer has to ask for it. One visible result is that `thinking` blocks can lead any Claude Opus 5.6 response. A request either omits `thinking` or sets its type to `"adaptive"`, and the effort level in `output_config` governs how much the model thinks.

Settings carried over from other models fail with a 400 error, and each has a replacement.

**`between_tools`, from Claude Sonnet 5.5.** There, `thinking: {"type": "between_tools"}` turns off up-front thinking. On Claude Opus 5.6, use `"adaptive"` or drop the field, lower the effort for less thinking, and increase `max_tokens` so that thinking has room. A request with `"max_tokens": 4096` and the `between_tools` type can become one with `"max_tokens": 16000`, `"output_config": {"effort": "low"}` and no `thinking` field.

**Thinking budgets, from Claude Opus 4.6, 4.5 and 4.1.** A request with `thinking: {"type": "enabled", "budget_tokens": N}` gets this message:

```text
"thinking.type.enabled" is not supported for this model. Use "thinking.type.adaptive" and "output_config.effort" to control thinking behavior.
```

In the Python SDK, `thinking={"type": "enabled", "budget_tokens": 10000}` gives way to an adaptive type paired with an effort level:

```python
client.messages.create(
    model="claude-opus-5-6",
    max_tokens=16000,
    thinking={"type": "adaptive"},
    output_config={"effort": "medium"},
    messages=[{"role": "user", "content": "..."}],
)
```

The other levels are `"low"`, `"high"`, `"xhigh"` and `"max"`. The recommended method is empirical: start from `medium` and test a few levels against real tasks instead of deriving one from the former token budget.